The `event_deltas[]` query parameter turns on live previews for one Claude Managed Agents (beta) stream connection. Repeat it once for each event type to preview. It accepts two values, `agent.message` and `agent.thinking`. A 400 error is returned for any other value, and also for a request carrying more than 100 values.

```text
GET /v1/sessions/{session_id}/events/stream?event_deltas[]=agent.message&event_deltas[]=agent.thinking
```